Enterprise Frontier Safeguards (EFS, beta) counts the Sealed Safety Data retention period from the time the customer sends the request. Sealed Safety Data means the prompts, responses, and model reasoning that Anthropic encrypts in its own format and stores in the customer's bucket. Because the period is up to 28 days and is measured from the request, data from a request sent today has a window that opens today.